Jonas is choosing a language for a new agent service. He wants his own code to run at the moment an agent session begins and again when it finishes, so that his dashboard shows which sessions are active. His team is comfortable in both Python and TypeScript.

The Claude Agent SDK handles this with hooks, which intercept agent behavior at key execution points called events, but the two languages do not offer the same set. The TypeScript SDK supports additional hook events beyond those of the Python SDK, including `SessionStart`, `SessionEnd`, `TeammateIdle`, and `TaskCompleted`. Because Jonas needs `SessionStart` and `SessionEnd`, TypeScript is the SDK that fits. He registers his callbacks through the `hooks` parameter of `query()`. An event such as `PreToolUse` is available in both languages.